**Andrew Baker on what Capitec's engineers now reach**

Andrew Baker, Capitec's Group CIO, spoke in Anthropic's customer story about the work that the South African bank's engineering now reaches with Claude. “The stuff that we get to now, we couldn’t have dreamt of getting to,” he said. The story places the remark after its account of Capitec's internet banking going to production and of the bank's heavy investment in agentic testing, or testing by AI agents, where Claude has already found faults.